A type checker started complaining in Rafael's deployment script. He had registered an outside key entry as a trial, wanted to have it checked, and then planned to remove it, and he had annotated both results with the type that registration returned.

The Anthropic Python SDK offers both steps on its beta external keys resource, and each step has a response type of its own:

```python
check = client.beta.organization.external_keys.validate(external_key_id)
gone = client.beta.organization.external_keys.delete(external_key_id)
```

Validation is a POST to /v1/organizations/external_keys/{external_key_id}/validate and comes back as `ExternalKeyValidateResponse`. Deletion is DELETE /v1/organizations/external_keys/{external_key_id} and comes back as `ExternalKeyDeleteResponse`. Neither call returns `BetaExternalKey`, the type that `create`, `retrieve` and `update` give, which explains Rafael's errors. Both methods take only the `external_key_id`, so his fix is limited to the two annotations.